**A hotfix the next apply will supersede**

A product manager on a museum audio-guide app corrected an exhibit date by publishing a new version of the agent's instruction folder directly, skipping the repository. The developer's next plan prints a warning.

The folder is an `anthropic_skill`, a set of files published as a skill by the Anthropic Terraform provider. A version published outside Terraform makes the next plan show "Skill changed outside Terraform". The plan can't display which file contents differ. It proposes publishing the files declared in the configuration as a new version, and the next apply carries that out.

An agent that lists the skill without a `version` uses the latest, so it would get the declared files, which lack the correction. To keep the fix, ask the author what changed and copy it into the declared files before running `terraform apply`.